In the Claude for Manufacturing plugin, the `customer-inquiry-intake` skill has staleness checked every time it runs and every time `rfq-to-quote` runs. A stale inquiry is one whose customer has not replied within the set interval. The check reads `stale_after` from the Open work page, which lets a new chat surface stale inquiries even with nothing attached. The clock starts at `questions_sent_at`. Where no send has been recorded, it starts at `received_at` instead, and the skill says so.